**Three ways to follow a Managed Agents run**

Following a Claude Managed Agents run can be done three ways. Polling `GET /v1/sessions/$SESSION_ID` returns `status`, `usage` and `outcome_evaluations[]`. The full event history can be read and filtered by type:

```
GET /v1/sessions/$SESSION_ID/events?types[]=agent.tool_use
```

Live delivery has an ordering rule: the connection has to be open before any events are sent, since earlier events never reach it. It needs the header `accept: text/event-stream`, and `-N` keeps curl from buffering. That live channel is the SSE stream at `/v1/sessions/$SESSION_ID/events/stream`.